**Which Adobe for Creativity Prompt Fits the Job? A Decision Guide**

The listing for Adobe for Creativity, a plugin in the Claude marketplace, pairs each suggested use with an example prompt. The questions below match a starting situation to one of those prompts.

*Do you have headshots that need polishing?* Polished headshots are a listed use, and the example reads "Use portrait refinement to edit these headshots."

*Is the goal a promotional piece that fits your brand?* Look to the on-brand content example, which draws on the design library: "Make an Instagram story for my boutique sale from the design library."

*Does an existing post need to run on more than one network?* Ask for social variations. The listing's version names three platforms: "Create social variations of this post for Instagram, LinkedIn, and TikTok."

*Does a video need to fit a particular format?* Resizing covers this case, and the sample request is "Resize this video for YouTube shorts."

*Would a short selection of highlights serve better than the full video?* The use labeled "Quick Cut" applies, with the prompt "Create a 30-second highlight reel from this video."

Instagram appears in two of these examples, and they differ in what they start from. The boutique sale prompt makes a story from the design library, whereas the social variations prompt begins with a post that already exists.